**Two ways a Claude Managed Agents session reaches GitHub**

Claude Managed Agents offers two mechanisms for working with GitHub, and they do different jobs. The first is a mount: you attach a GitHub repository to the session sandbox as a session resource, and the repository is cloned there. The second is a connection to the GitHub MCP server, which the agent uses for making pull requests. MCP here refers to an external tool server that the agent definition declares by URL. An agent that reads code and then proposes changes typically uses both mechanisms together.

The feature is in beta and sits behind the beta header `managed-agents-2026-04-01`. Three platforms carry it, each at beta status: the Claude API, Claude Platform on AWS, and Claude Models on Google Cloud (Anthropic managed).

Repeat use of a repository gets cheaper in time. Mounted GitHub repositories are cached, so when a later session mounts a repository that an earlier one already used, it starts faster.

Retention is a separate matter to understand before adopting the feature. A session is a stateful resource, and its transcript remains stored until you delete it. For that reason Managed Agents is not eligible for zero data retention (ZDR). One exception exists: self-hosted Managed Agents under Legacy ZDR.